"Do not look anything up online," says the prompt for an agent that tidies the firmware code of a greenhouse sensor. The developer would rather remove the ability than ask politely, since the job only involves code already in the repository.

Claude Managed Agents handles this in the built-in agent toolset's configuration. `default_config` sets the baseline for the toolset, and `configs` adjusts single tools by name. With the Python SDK's beta client:

```python
agent = client.beta.agents.create(
    name="Firmware Tidier",
    model="claude-opus-5-6",
    tools=[{
        "type": "agent_toolset_20260401",
        "default_config": {"enabled": True, "permission_policy": {"type": "auto"}},
        "configs": [
            {"name": "web_fetch", "enabled": False},
            {"name": "web_search", "enabled": False},
        ],
    }],
)
```

The toolset is on by default with the `auto` permission policy, while `web_fetch` and `web_search` are each switched off. These two tools run on Anthropic's servers, and neither `unrestricted` networking nor a self-hosted environment limits them. Leave them disabled unless the job needs the web.